# Code review: handling billing errors in a Linked billing back end

This Python helper maps errors to customer messages in an app that uses Linked billing (Claude Platform OAuth, beta) to bill Claude API requests to customers' organizations. The `error` argument is the app's own string holding the error name.

```python
def message_for(error):
    if error == "linked_organization_spend_limit_reached":
        return "You reached your cap for our app."
    if error == "user_profile_billing_not_authorized":
        return "Temporary problem. Try again shortly."
```

**Comment 1: the first message claims too much.** That error has three possible sources: the spend cap for this app, the organization's **Monthly spend limit**, or no credit that can pay. Nothing in it identifies the source, and the app has no view of the cap or how much is used. Ask the customer to check each one.

**Comment 2: the second message misleads.** This is the error that follows an ended connection, typically within about 10 seconds, provided the app still exists and nothing replaced the connection. Offer to link again. The profile reads **Unlinked** on the User profiles page and can be used for the new link.

**Comment 3: a case is missing.** A request sent with the ended connection's access token can receive `401 authentication_error` in place of that error, so the caller should consider an ended connection there too.

**Comment 4: errors shouldn't be the only signal.** No webhook event or email arrives when a customer unlinks. Add a periodic check of link status.

```python
def message_for(error):
    if error == "linked_organization_spend_limit_reached":
        return "Check your cap for our app, your Monthly spend limit, and your credit."
    if error == "user_profile_billing_not_authorized":
        return "Link your Claude organization again."
```